Style checkers on Lena's projects print hundreds of unsorted lines, and as a consultant moving between JavaScript, Python and Ruby code she wants a report that shows what matters first. The sample `lint` command of the `code-quality` example plugin, in the plugin-structure skill of the plugin-dev plugin (anthropics/claude-plugins-official), is a model for such a Claude Code command. Its instructions tell Claude to detect the project type and installed linters, the tools that check code for problems, and then run the appropriate ones (ESLint, Pylint, RuboCop, etc.). Results are to be organized in three groups: critical issues (must fix), warnings (should fix) and style suggestions (optional). For each issue, the command asks for the file path and line number, a description and a suggested fix if one is available. Lena can copy those groups and fields into her own `commands/lint.md`.